Someone who wants a ready-to-use template for an offer letter, a waiver or a settlement release can get one from a library installed by a skill in the Propper plugin for Claude. The same library covers non-disclosure agreements (NDA) in mutual and one-way forms, contractor and consulting agreements, a statement of work (SOW) and a master services agreement (MSA). The skill that installs it is agreement-starter-pack.